**Q: How should I split up the Python code for a Claude eval? One big loop, or something more structured?**

The Claude Academy course "Building with the Claude API" splits its core eval pipeline into three Python functions, each with one responsibility:

- `run_prompt` handles a single prompt. It merges a test case into the prompt template, sends it to Claude and returns the output.
- `run_test_case` handles a single test case end to end. It calls `run_prompt` and then grades the result.
- `run_eval` coordinates the whole dataset. It calls `run_test_case` for each case and gathers the results.

The calls are nested, so `run_eval` sits at the top and `run_prompt` at the bottom. The prompt text lives in `run_prompt`, and the grading logic belongs in `run_test_case`.